Attribution of an individual user message to its sender is available when the remote (cloud) session is owned by an agent. The Compliance API's messages endpoint, `GET /v1/compliance/apps/sessions/remote/{session_id}/messages` for Claude Enterprise organizations, records that user on the message when one is attributable. Expect `null` everywhere else, and never expect a value on a message whose `role` is `assistant`. The field that holds the sender is `sent_by_user_id`.